Claude Code is one example of an agent harness, the software around the model, that allows context to be saved to external files; other harnesses compact context. When running a current Claude model (including Claude 4.6 and later or Claude Haiku 4.5) in such a harness, consider saying so in the prompt. Without that information, Claude might sometimes try to close out its work near the context limit. Anthropic's sample prompt explains that compaction is automatic, asks Claude to save progress and state to memory before the window refreshes, and finishes with:

```text
Never artificially stop any task early regardless of the context remaining.
```